The answered-prompts metric in Claude for M365 counts the permission prompts that users answer, and the add-in sends it to Anthropic. It says whether the answer came from a mouse, finger, or pen, from a key pressed on one of the prompt's buttons, or from a key pressed elsewhere in the pane. It also says whether the Enter key was pressed while the prompt was open and no control in the pane had the keyboard's focus. No other metric carries these two details, and neither do usage events.